Paralegals on Windows PCs report the same loop to their IT contractor. They try to connect their Microsoft account in Claude Desktop, a sign-in window shows `AADSTS50011`, they close it, and the next attempt ends identically. No browser ever opens.

This is how the local Microsoft 365 connector in Claude Desktop on 3P behaves on Windows when the broker redirect URI is missing. The OS identity broker shows the Entra error in its own sign-in dialog. Closing that dialog counts as canceling, so the fallback to browser sign-in is never triggered. Every attempt ends at the same error until the contractor registers the Windows broker redirect URI on the local-mode app registration.

Setting the `microsoftAuthBroker` configuration key to `disabled` would use the browser instead. However, device-based Conditional Access policies block those tokens unless the browser provides the device identity.